**The Claude Code sandbox (`/sandbox`)**

The sandbox puts an OS-level limit on the filesystem and network access of Claude's shell commands in Claude Code. You turn it on by running `/sandbox` in a session, and it works on macOS, Linux and WSL2. It also picks up your `Read` deny rules and `WebFetch(domain:...)` rules. The sandbox isn't a security boundary. To limit what Claude Code itself can reach, run Claude Code in a container or virtual machine.